Users of Claude Code wanted to pass their setups on to teammates and to the wider community, according to Anthropic. The company reported watching those setups grow more powerful as it released extension points for customizing Claude Code, namely slash commands, agents, Model Context Protocol (MCP) servers, and hooks. That wish to share was the reason Anthropic gave on October 9, 2025 for building plugins.